**Tracking API usage and paging bulk results in Salesforce**

Two jobs in Salesforce REST API work are handled by headers, as the salesforce-api skill in anthropics/claude-tag-plugins explains. Continuing through the results of a bulk query needs a continuation token, which comes in `Sforce-Locator`. Watching how much of the API call budget is spent over a rolling 24-hour window means reading a value shaped like `api-usage=<used>/<max>`, and the header that carries it is `Sforce-Limit-Info`.